**Claude GitHub App for Claude Tag**

The Claude GitHub App is the way to give Claude Tag access to GitHub repositories. Claude Tag also has a custom connector form for services with an HTTP API, offering credential types such as Bearer, Basic, and OAuth 2.0 client credentials. For GitHub repositories, an admin should use the Claude GitHub App rather than one of those credential types.